A scheduled task in Claude can serve as a recurring reminder. To create one, open claude.ai, start a new chat and paste a prompt that gives the schedule, then says what the reminder should contain. Claude Academy's AI Fluency for Scientists (beta) course supplies a sample that begins:

```
Set up a scheduled task that runs every weekday at [a time of day] for the next eight weeks.
```

After describing the reminder's content, the sample closes with a delivery request: "Send it by email if you can. If you can't, tell me where I will see it."